Computer use pricing on the Claude API is standard tool use pricing. Declaring the tool adds definition overhead, and running it consumes more tokens: screenshot and zoom images that your application returns in tool results are billed as image input, and tool execution results sent back to Claude consume tokens as well. If the request also includes the bash or text editor tools, those carry token costs of their own.